A team behind a call-center summarization product plans to publish its app early in the week and announce it later, assuming that Anthropic's approval will fill the gap. The app lets client organizations link and be billed for their Claude usage. The team's own company gets invoices from Anthropic and buys no prepaid credits.

There will be no gap. In Linked billing, part of the Claude Platform OAuth beta, Anthropic normally reviews an app before it opens to customers. An organization with invoiced billing, the arrangement this company has, skips that review. The app is live the moment it's published, which the Claude Console shows as the status **Active**: any eligible customer can link to it. The team should therefore click **Publish app**, and confirm with **Publish app** in the dialog box, only when it is ready for real customers.